# Worked example: reading a `BetaExternalStorage` object

An administrator wants to know which bucket stands behind an External Storage and what state it is in. In the Claude API's beta organization API, an External Storage is a bucket held in the organization's own cloud account, and every Workspace attached to it has its inference data written there by Anthropic. The administrator calls Get External Storage and receives a 200 response like Anthropic's example:

```json
{
  "id": "estrg_01SDCCSbTxrXDpWc1phhtcfK",
  "created_at": "2024-10-30T23:58:27.427722Z",
  "display_name": "display_name",
  "provider_config": {
    "account_id": "111122223333",
    "bucket_name": "acme-safety-retention",
    "region": "us-east-1",
    "type": "aws"
  },
  "setup_template_version": "2",
  "status": {
    "type": "pending_configuration"
  },
  "type": "external_storage",
  "updated_at": "2024-10-30T23:58:27.427722Z",
  "user_profile_id": "uprof_01SDCCSbTxrXDpWc1phhtcfK"
}
```

**Which bucket is it?** The answer is inside `provider_config`. For this AWS bucket it has four keys: `account_id` is `111122223333`, `bucket_name` is `acme-safety-retention`, `region` is `us-east-1`, and `type` is `aws`.

**What state is it in?** The `status` field is a nested object, and its `type` reads `pending_configuration`.

**What kind of object is it?** The top-level `type` is `"external_storage"`. Three keys named `type` appear in this body, at the top level, in `provider_config` and in `status`, and each describes something different: the object, the cloud provider and the state.

**What else is recorded?** The object has its `id`, a `display_name`, and the timestamps `created_at` and `updated_at`. It also carries `setup_template_version`, sent as the string `"2"`, and `user_profile_id`, shown as `uprof_01SDCCSbTxrXDpWc1phhtcfK`.